Preserved thinking blocks are the default on every Claude Fable and Claude Mythos model, Claude Opus 4.5 and later Opus models, Claude Sonnet 4.6 and later Sonnet models, and Claude Haiku 5.5. On these, passing non-tool results to a request with thinking keeps the messages prompt cache valid. On other models, all previously cached thinking blocks are stripped from context, and any messages that follow them are removed from the cache. The tools and system caches remain valid in both groups.